**Anatomy of an endpoint URL for Claude in Microsoft Foundry**

Every request to Claude in Microsoft Foundry goes to an address of this form:

```
https://{resource}.services.ai.azure.com/anthropic/v1/*
```

**Where `{resource}` comes from.** It is the name of your Foundry resource, the Azure object that holds security and billing configuration. You may select an existing resource, create one, or create a Foundry project, which produces a resource for you. Whichever route you take, the resource has to be in an Azure region where your Claude model is available. Network access can be restricted by adding the resource to a private network (Azure Virtual Network).

**How an Anthropic SDK arrives at the address.** The SDK's Foundry client accepts one of two parameters. Given `resource`, it constructs `https://{resource}.services.ai.azure.com/anthropic/` itself. Given `base_url`, it uses the full URL that you supply, such as `https://example-resource.services.ai.azure.com/anthropic/`. The two are mutually exclusive, so pass only one. The client also reads `ANTHROPIC_FOUNDRY_RESOURCE` (the resource name), `ANTHROPIC_FOUNDRY_BASE_URL` (the full base URL) and `ANTHROPIC_FOUNDRY_API_KEY` (the key) from the environment if they are defined. C# is the one SDK in which the base URL variable is not an alternative to the resource name.

**What does not change the address.** The authentication method has no effect on the URL format. An API key travels in an `api-key` or `x-api-key` header, or is handed to the SDK. A Microsoft Entra ID token goes in an `Authorization: Bearer {TOKEN}` header. For Claude Mythos models, use Entra ID tokens.